The Message Batches API discount is 50 percent off standard API prices, and it covers all usage in a batch. No category of token is left out: input tokens get the reduction, output tokens get it, and any special tokens get it too. The API processes Messages requests asynchronously, which suits work such as large-scale evaluations or data analysis that needs no immediate response.